**Q: What type comes back from Claude Tag's Get Bundle Target? I'm modelling the response and assumed one fixed shape.**

Model it as a union. The beta Get Bundle Target endpoint of the Claude API (`GET /v1/organizations/claude_tag/bundles/{bundle_id}/targets/{target_id}`) returns a `BetaClaudeTagBundleTarget`, and that type is one of two variants:

- `BetaClaudeTagSlackChannelBundleTarget`
- `BetaClaudeTagSlackWorkspaceBundleTarget`

The split mirrors what a Bundle Target is: one Bundle attached to either one Slack channel or one Slack workspace. Further target types can be added, so leave a fallback branch in your handling for a variant you don't recognize.